In its posture step, the demand-intake skill of Anthropic's claude-for-legal litigation-legal plugin asks whether the letter's tone should be measured, assertive or aggressive. The choice depends on the relationship, the amount and whether litigation is likely. It also asks who signs: the user, the client, the GC (general counsel), or instructed solicitor/counsel. Claude is told "Don't assume" and to read any prior demand correspondence in the matter file, since it establishes the register.